Behind each spreadsheet, slide deck or document that Claude hands back in claude.ai is code that Claude wrote and ran itself. It uses languages such as Python or JavaScript along with common code packages, inside a private sandbox. You can put that same sandbox to other uses, including debugging a code snippet, running a data analysis or making a GIF. The name of this capability is code execution and file creation, and it is open to Free, Pro, Max, Ultra, Team and Enterprise users.